A warehouse inventory agent is being ported to Claude Sonnet 5.5. Its shared request builder attaches `block_binding` to every call so that reasoning invalidated by an edit is discarded quietly. After the developer sets the thinking type to `"between_tools"`, calls come back as 400.

On Claude Sonnet 5.5, `"between_tools"` takes the place of the `"disabled"` thinking type, and it does not accept `block_binding`. The Claude API rejects a request that carries both.

The fix is to omit `block_binding` whenever the type is `"between_tools"`. That has a consequence: `drop_block`, the mode in which the API drops a `thinking` block whose preceding history was edited, is unavailable there. The agent has to handle edits on its own side, either by only appending to the history or by stripping thinking blocks from the edited turn on.